**Growth on two fronts**

Every season, a farm-management agent on the Claude API gains integrations (irrigation valves, grain prices, tractor telemetry) and written playbooks (lambing, frost response, harvest scheduling). The portion of context sent with every request grows on both fronts, though a typical question touches one integration and perhaps one playbook.

Loading detail on demand keeps that fixed context small, and Claude Platform has a feature for each kind of growth.

For the integrations, tool search lets Claude search the tool set and load only the relevant schemas. They are appended, which preserves the prompt cache.

For the playbooks, Skills apply. Each playbook becomes a folder with a `SKILL.md`, its description stays in context by default, and Claude reads the full file when the task calls for it. A frost warning then brings in the irrigation tools and the frost playbook alone.